Over a year, Diego wrote five small fetch wrappers and his own response types for an internal dashboard at a travel agency. All five target `/v1/organizations/federation_rules`, and he is tired of maintaining them.

The Anthropic TypeScript SDK already covers these calls as the beta resource `client.beta.organization.federation.rules`, which manages an organization's federation rules. `create` is POST /v1/organizations/federation_rules. `retrieve` is GET and `update` is POST on /v1/organizations/federation_rules/{federation_rule_id}, and `archive` is POST on that path plus `/archive`. Those four return a `BetaFederationRule`. `list`, a GET on /v1/organizations/federation_rules, differs: it returns a `BetaFederationRulesPageCursor`.

```ts
const rules = client.beta.organization.federation.rules;
await rules.create({ ...params });
await rules.retrieve(federationRuleID, { ...params });
await rules.update(federationRuleID, { ...params });
await rules.archive(federationRuleID, { ...params });
await rules.list({ ...params });
```

`params` is a placeholder for each request's parameters, and `client` is the SDK client.